Sofia is writing a Claude Code mod with its own pane that shows output from a file watcher. The watcher has to stay alive, so relaunching it over and over is a poor fit. She also wants her mod to hold off on attention-grabbing updates while someone is reading older messages.

Claude Code 2.1.336, released December 3, 2026, added two capabilities for mods that match these needs. The first, `$.process.open`, holds a long-lived child process, so her mod can keep the watcher running.

The second, `view.isScrolledBack`, tells a mod when the fullscreen transcript is scrolled away from the bottom. Sofia checks it to learn whether the user has scrolled up, and quiets her updates when they have. That signal describes the fullscreen transcript specifically.